An operations administrator notices that her authorization server downloads the same small JSON file from one MCP client's website every time anyone signs in. A colleague proposes saving each file for a month to cut the traffic.

The files are OAuth Client ID Metadata Documents: JSON descriptions of clients, hosted at the HTTPS URL that serves as the client's ID. Model Context Protocol proposal SEP-991, created on 2025-07-07, addresses how long to keep them. Servers SHOULD cache the fetched metadata while respecting HTTP headers, and the recommended maximum is 24 hours.

Caching is therefore the right fix, but a month is far beyond the recommendation. She should have the server follow the HTTP cache headers returned with each document and cap storage at 24 hours. SEP-991 is Final and kept as a historical record, so later changes appear only in the current MCP specification and its changelog.